**C# project. Shared config adds `top_p` to every call, and a few calls end with a half-written assistant message. OK for Claude Sonnet 5.6?**

Both need to go, and either one alone can produce a 400 error from the Messages API.

The first problem is sampling. Claude Sonnet 5.6 requires that requests omit all three sampling parameters: `temperature`, `top_p` and `top_k`. Make your shared config skip them whenever the model is `claude-sonnet-5-6`.

The second is prefill, the practice of closing the conversation with an assistant turn that you started so that the model continues from it. On Claude Sonnet 5.6 the message list can't end that way. In the C# SDK (and in Go) that list is named `Messages`, and in the request body it is `messages`. Remove the trailing assistant turn from those calls.